Token Weather, a Claude Code mod from anthropics/claude-code-playground, maps context window usage to weather icons, with ☀ Clear meaning that under 25% of the window is used. On a 1M-token context window, ordinary work leaves the forecast at ☀ for a long time. The mod's README addresses this case directly and says of the long clear spell: "That's accurate."